**What's a clean way in Python to use one Pydantic class for both a strict Claude tool and my own validation?**

Let the class supply the schema and then check the result. In this Messages API tool for strict tool use, each `# ...` stands for code left out:

```python
class StampRequest(BaseModel):
    model_config = {"extra": "forbid"}
    # ...
    pe_license_number: str | None = Field(pattern=r"^PE-\d{5}$")
    # ...
stamp_tool = {
    # ...
    "input_schema": StampRequest.model_json_schema(),
    "strict": True,
}
stamp_request = StampRequest.model_validate(call.input)
```

`model_json_schema()` generates the tool's `input_schema`, and `"strict": True` makes the input Claude writes match it. The `"extra": "forbid"` config yields `"additionalProperties": false`, which strict requires on every object. Here `call.input` is the input Claude wrote for the tool call, and `model_validate()` checks it against the same class that produced the schema, so both sides share one set of rules.